**Q: I'm new to Claude Code. To hide a skill I don't need, do I have to edit or delete its SKILL.md file?**

You can leave `SKILL.md` alone. The `skillOverrides` setting hides or collapses a skill from a settings file. It is an object that maps each skill's name to a value, and Claude Code applies that value to the skill list Claude sees and to your `/` autocomplete:

```json
{
  "skillOverrides": {
    "deploy": "off"
  }
}
```

Here `"off"` removes `deploy` from both places. The key works in any settings file and is unset by default, which leaves every skill `"on"`. One exception matters: overrides don't apply to skills from plugins installed from a marketplace. Manage those through `/plugin`.